**Getting a 409 on a Managed Agents agent update, even though the values I'm sending are identical to what's stored. Bug?**

This is expected behavior. In Claude Managed Agents (beta), an agent update can include an optional `version` field, whose value has to be 1 or higher. If you include it, the number must equal the agent's current version. A mismatch returns 409, and it does so even when your fields would change nothing.

So the 409 tells you that the version you sent isn't the current one. Read the agent again to get its current `version`, then retry the update with that number. Leaving `version` out is also permitted, and the update then applies whatever version the agent is at.